To check each tweak to a moving company's quote assistant, a developer wrote a throwaway script that fires one sample request and prints the answer. Keeping the script in step with her edits now takes longer than the edits do.

The assistant is a Claude Managed Agents agent, and the Claude Console already includes an inline session runner for this job. It is the fastest way to check that a system prompt and a tool selection produce the expected behavior. Once the agent is configured in the Console builder, she starts a test session directly, sends something like "two-bedroom flat, third floor, no lift," and judges the result against what she intended.

The Console agent builder is in beta on every model, as is Managed Agents on the Claude API and Claude Platform on AWS. Session transcripts persist until deleted.